Skills over MCP, the beta that lets an MCP server deliver skills to Claude alongside its tools, came with a warning in Anthropic's November 24, 2026 announcement. Anthropic tells users to use servers they trust and gives two reasons. A server can change its skills at any time, and a skill can direct Claude to run code.